When a user asks Claude to find duplicate photos, free disk space, find documents by topic, or tidy or sort a folder, the Desktop Steward plugin in the Claude marketplace has a component whose description says to use it for requests like these. Its stated job is handling files and paperwork on the user's computer through Desktop Steward. The plugin's listing shows it under "What's included" with the lowercase, hyphenated name desktop-steward.